**Briefing: Investor Letters and Meeting Support with Claude**

This briefing covers two investor relations use cases from Anthropic's guide "The AI investment firm," along with the result the guide reports for the function as a whole.

**Letters and quarterly commentary.** Claude's draft of an investor letter draws on four inputs from the reporting pack: performance, attribution, updates on portfolio companies, and notes from portfolio managers. Once the draft exists, Claude follows a Marketing Rule skill to check it. The guide calls this a first-pass check.

**Allocator meetings.** The guide describes an agent working on both sides of a meeting with an allocator, an investor in the firm's funds or a prospective one. Ahead of the meeting, the agent pulls together likely questions, recent communications and the relationship history. Once the meeting is over, it logs notes and follow-ups in the CRM, the customer relationship management system.

**Stated outcome.** Anthropic summarizes the effect on investor relations as follows: "Questionnaires and data requests go out sooner, in consistent, sourced language. Teams produce decks and factsheets in-house." This statement covers the investor relations chapter as a whole, which also includes questionnaires, investor data requests and presentation materials. It is Anthropic's own description in the guide and comes without figures.